Marta has run out of things to check. At her media agency, which is on a Claude Enterprise plan, the Google Workspace attributes for SCIM provisioning and single sign-on look identical, yet one editor still cannot reach his seat.

This is one of four situations in which Claude's Support team should be contacted about an SSO/SCIM email mismatch. The others are needing confirmation of the email Claude recorded during SCIM provisioning for specific people, needing help cleaning up ghost accounts (wrong-email seats) or rogue free organizations, and hitting an out-of-seats error despite available contracted seats. Marta's request includes her organization's domain, the editor's email and screenshots of her attribute mappings. Admins of Console organizations that use SCIM provisioning send the same three items.